**Retiring a stored credential or a whole vault in Managed Agents**

Per-end-user tokens in Claude Managed Agents are stored as credentials inside vaults, and each of the two resource types has an archive endpoint of its own. Retiring a single credential takes two identifiers, the credential's ID and, as `vault_id`, the ID of the vault holding it. Retiring the vault takes only the vault's ID and does not cascade to the credentials. The Anthropic Python SDK (`beta` namespace) names these methods `client.beta.vaults.credentials.archive` and `client.beta.vaults.archive`.

```python
# client = Anthropic(); vault and credential already exist
# one credential
client.beta.vaults.credentials.archive(credential.id, vault_id=vault.id)

# the vault itself
client.beta.vaults.archive(vault.id)
```